**Q: Claude finished my fix in Cowork, but `git push` was blocked and so was publishing to npm. How do I get the work out?**

Do the upload yourself. Ask Claude to make the changes in a folder you connected to the task. Open a terminal on your own computer, go to that folder, and review the changes. Then commit and push them, or run the publish command.

In Cowork tasks, `github.com`, `registry.npmjs.org`, `registry.yarnpkg.com` and `crates.io` are download-only. The block doesn't apply when **Which sites to allow** is **Any website**, or when your organization's **Domain allowlist** is **All domains**. Claude Desktop also doesn't block these uploads if your organization deploys it with its own model provider.